Attaching a memory store to a session does not guarantee that the agent can see it when Claude Managed Agents runs tools in a self-hosted sandbox. Take a store named `team-notes`: the session starts and proceeds, but `/mnt/memory/team-notes/` offers the agent no content, and no change made during the run returns to the store. This outcome occurs when the session is served by the worker of the `ant` CLI, `ant beta:worker poll`, which has no support for mounting memory stores.